**Which file the MCP Inspector CLI catalog methods can write**

`servers/add`, `servers/edit` and `servers/remove` in the MCP Inspector CLI write only the writable catalog of named servers. That catalog is selected with the `--catalog` flag or the `MCP_CATALOG_PATH` environment variable, or it is the default catalog. Combining any of the three methods with `--config` is refused, even though `--config` is a valid way to pick a server for methods that connect, such as `tools/list`.

```bash
mcp-inspector --cli --catalog ~/.mcp-inspector/mcp.json --method servers/remove --server my-server
```